Errors that begin at 10:00 on a Claude Platform workspace may trace back to a problem that started as early as 09:00, with no alert in between. This pattern fits an unreachable key management service, the system holding the workspace's customer-managed key (CMEK), which is the encryption key you control. Requests can keep working for up to an hour after the service becomes unreachable and then fail, and no one receives a notification.